# Troubleshooting: A File From One Managed Agents Session Is Missing in the Next

**Symptom.** On Monday, an agent on Claude Managed Agents (beta) used its file tools to save `notes.md` in a cloud environment. On Tuesday, a new session in the same environment cannot find the file with `bash`, although Monday's conversation is still visible.

**Cause.** The file and the conversation live in different places. `bash` and the file tools run in the sandbox, and in a cloud environment every session receives its own isolated Linux container. Filesystem state does not carry from one session to another, so Tuesday's container never held `notes.md`.

Monday's conversation remains because session history is not in the sandbox at all. Managed Agents deliberately keeps session history, vault secrets, and the agent loop outside it. History sits on Anthropic's servers until someone deletes the session. The agent loop also runs on those servers, within the tool set, permission policies, and budget that you set.

**What sessions can share.** A memory store is the exception to the separation. Sessions that attach the same memory store share it, so take that into account when deciding which sessions attach a given store.

**Related checks.**

- If `bash` or a file tool cannot do something in the new session, look at the three limits on those tools: environment networking, the tool set, and permission policies.
- To find out who can reach Monday's history, review the workspace's API keys and the Developer and Admin roles in the Claude Console. Deleting the session is the remaining limit on that history.